A conversation too long for the safety check used to cause every checked tool call to be denied when Claude Code's auto mode ran with the server-side classifier. Version 2.1.302 improved this case by compacting the conversation instead. For the client-side classifier, that version brought a different change, a way to pick which model does the classifying. The setting has no influence on which model server-side auto mode uses, and its name is the environment variable `CLAUDE_CODE_AUTO_MODE_MODEL`.